**Q: What does a Claude Code self-hosted runner actually do the moment it gets `SIGTERM`? I figured it just dies like most CLI tools I've used.**

It shuts down in an orderly way. On `SIGTERM`, the runner first stops accepting new sessions. It then begins a graceful shutdown called a drain, during which it ends the sessions it holds and runs the `post-session` lifecycle hook.

The exception is when you set `--defer-shutdown-max-min`, which requires Claude Code v2.1.238 or later. With that flag, the runner still stops taking new work on the first signal, but it delays the drain and goes on serving the sessions it already holds for up to the number of minutes you give. Self-hosted environments are in public beta on Team and Enterprise plans.